**Q: Interest from other IRC teams in the Burkina Faso Claude dashboards: did it come from word of mouth?**

Yes. Kristy Crabtree, the International Rescue Committee's (IRC) Global Lead of Technology for Programs, told Anthropic that both the nutrition team and the economic recovery team want to do the same thing as the Burkina Faso health pilot, "just from word of mouth." That pilot used Claude to turn inconsistent frontline health data into offline HTML dashboards. Crabtree described the spread in her own words: "This is trying to scale on its own."